A person who can open their moved Claude Design projects from a link, export them, and delete them, but can't edit them, change their sharing, or use Claude on them, may have had a role change since the move to Claude. The projects themselves remain in place, with no deletion triggered. That pattern is what happens when a role loses Artifacts, and it lasts until Artifacts is added back to the role.